The output of a cache probe is eight numbers: four usage meters for each of two requests. A cache probe is a scratch script that tests Claude API prompt caching by sending one representative request twice, byte-identical. For the first response and again for the second, it prints `input_tokens`, `cache_creation_input_tokens`, `cache_read_input_tokens` and `output_tokens`. In Python, with each response's usage held in a dictionary, the printing step looks like this:

```python
METERS = (
    "input_tokens",
    "cache_creation_input_tokens",
    "cache_read_input_tokens",
    "output_tokens",
)

def print_meters(first_usage, second_usage):
    for name in METERS:
        print(name, first_usage[name], second_usage[name])
```

Producing these figures takes live, billed calls.